**Q: I've worked program integrity for years, and my worry with AI tools is invented numbers. I assume the anthropics/healthcare fraud-detection skill just has the model read claims and decide what looks off?**

No, detection in that skill does not come from the model. The fraud-detection skill orchestrates what it calls a three-tier investigation. A deterministic floor does the detecting, screening Medicare/Medicaid claims against the public rulebook: NCCI MUE, OIG LEIE, CMS enrollment and PFS. The model works on top of that floor, where its role is to judge findings and narrate them. Every allegation involving a dollar amount or a rule traces back to the deterministic floor, which is the design's answer to your concern about invented numbers.